A product manager for an internal tools group spends weeks on design documents, only to find that engineers could have built a working version in less time. She is looking for a lighter way to plan.

Fiona Fung, Director of Engineering for Claude Code and Claude Cowork, told Code w/ Claude SF 2026 that her team replaced heavy pre-planning with what she calls just-in-time (JIT) planning. She likened it to JIT compiling: doing just the right amount at the right time. In practice, the Claude Code team's planning shifted away from design docs toward discussions in pull requests (PRs) or prototypes. Because the space moves fast, the team did not do a lot of product reviews. Fung summarized the process in three steps: prototype, get a lot of internal users on it, and start acting on their feedback.